When a session's OAuth token doesn't have the `user:profile` scope, Claude Code can't fetch the plan's usage, and the structured `/usage` report in the TypeScript Agent SDK shows this with a `null`. The field affected is `SDKUsageReport.rate_limits`, which is `null` in any case where the plan's usage couldn't be retrieved. When retrieval works, that object carries `limits`, the plan's usage rows, and can carry `extra_usage`, the spend of usage credits. Check for `null` before reading either one. The `SDKUsageReport` type is experimental and has been exported since Agent SDK v0.3.273.